**`GoogleCloudClientOptions` in C#, with the Java and Rust equivalents**

`GoogleCloudClientOptions` holds the `Project` and `WorkspaceId` values in the C# client for Claude Models on Google Cloud (Anthropic managed). Values set there win over the project and workspace ID found in environment variables. Java and Rust, whose clients are in beta like the C# one, offer builder methods for the same job:

| Language | Set on | Names |
|---|---|---|
| C# | `GoogleCloudClientOptions` | `Project`, `WorkspaceId` |
| Java | `GoogleCloudBackend.builder().fromEnv()` | `.project()`, `.workspaceId()` |
| Rust | `google_cloud::ClientBuilder::from_env()` | `.project()`, `.workspace_id()` |